Priya runs IT for a logistics firm with several hundred Claude users. She wants only a few trusted people opening tickets with Anthropic's staff, and she wants warehouse planners and analysts to get quick answers to everyday questions without waiting on her team. Her current approach is a reminder email asking people not to file tickets themselves.

The Support contacts setting on the Claude Enterprise plan does this directly. It lets an organization choose which of its members can open tickets with Anthropic's human support team. Priya can designate her trusted people as support contacts, provided she is a Primary Owner or Owner. Every user who isn't configured as a support contact gets help from AI support instead, which can answer many common questions instantly.